**How do I find Claude Code sessions that started without the hook we deliver from the Enterprise Admin Console, and work out why?**

In your OpenTelemetry collector, find each `session.id` that has a `managed_settings_resolved` event with `managed_settings.trigger` set to `startup`, but no `hook_registered` event for your hook. Group those sessions by `service.version`, which is the Claude Code version.

Versions before 2.1.336 ignore console hooks, which explains that group. Those versions also leave out `host.name`, so identify them by `enduser.id` or `process.owner`. For sessions on 2.1.336 or later, one cause is a computer that doesn't accept your organization's commands, because a computer applies the console's `hooks` only if it accepts them.